**Worked example: two Claude Tag requests through a self-hosted Agent Proxy**

A Claude Tag session (Claude working in a Slack thread) makes two outbound requests through the organization's self-hosted Agent Proxy, and Anthropic allows both.

**Request 1: a call the proxy forwards, using a credential saved in the organization's settings.** Anthropic can keep a network event, its record of an outbound request. The event holds the host, the time, Anthropic's decision, and the rule and credential that applied, with the credential's name. For a check on this one request, it holds the method and the path, so a path such as `/tickets?state=open` appears without its query string. It also identifies the session, its Slack threads, the members who posted there, and the Claude accounts that own and started the session. It has no headers, response status or body.

Because a saved credential was used, Anthropic can also keep a separate usage record, even when the credential holds only a secret reference. That record has identifiers (such as the session's, the credential's, the member's account ID, and the Slack team, channel and thread IDs), the credential's service type, Anthropic's decision, and a keyed hash of the host. It has no path, headers or body, has no set expiry, and ignores the data retention period.

**Request 2: GitHub traffic the proxy relays to Anthropic.** This event has the same base fields, again without headers, and adds the response status and up to the first 4 KB of each body, request and response. Removal of common secret patterns, and of the credential values Anthropic added from the response body, is best-effort only.

Had Anthropic refused either request, an event could exist for most refusals, including the reason.